A language-learning company might let people sign up from its connector in Claude and also log in on its website with the same Claude account. Both entry points share one registration and the client ID that comes with it. In signing in with Claude, which is in beta, that shared registration is the company's OAuth app, and no second one is created for the connector.